`permissions.deny`, `permissions.allow` and `permissions.ask` are Claude Code managed settings, the organization-wide policy that user and project settings cannot override. The first blocks specific tools or commands org-wide, the second explicitly allows trusted commands, and the third requires user approval each time. A fourth setting, `permissions.disableBypassPermissionsMode`, prevents use of the `--dangerously-skip-permissions` flag. Example values for each:

```text
permissions.deny                          Bash(curl:*), Read(.env)
permissions.allow                         Bash(npm run test:*)
permissions.ask                           Bash(rm:*)
permissions.disableBypassPermissionsMode  "disable"
```